An online newsroom wants a status board showing each time its headline-drafting agent job executed. The developer assumes that fetching a list of past executions is a "list" operation and notes `deployments.list` as the requirement.

On Claude Models on Google Cloud (Anthropic managed), those executions are deployment runs, and Google Cloud IAM puts reading them under `deployments.get`. That holds for listing runs as well as for fetching one:

| Route | Permission |
| --- | --- |
| `GET /v1/deployment_runs` | `deployments.get` |
| `GET /v1/deployment_runs/{deployment_run_id}` | `deployments.get` |
| `GET /v1/deployments/{deployment_id}` | `deployments.get` |
| `GET /v1/deployments` | `deployments.list` |

`deployments.list` authorizes only the last route, which lists the deployments themselves. A caller missing `deployments.get` gets an HTTP 403 error on the run routes. The predefined Admin, User and Viewer roles all include both permissions, so the read-only board can run under `roles/claude.viewer`.